Mei inherited a C# research assistant whose Claude dependency for Amazon Bedrock has been frozen at 0.10.0 since June 2026. Her manager came back from a planning meeting with two newer API capabilities on a sticky note and asked whether the frozen version could handle them or the team needed an upgrade ticket.

The two items were dreaming and MCP Tunnels, where MCP is the open standard of that name. The Anthropic C# SDK's Anthropic.Bedrock package added support for both in a single release, version 0.11.0, dated 2026-07-16. Version 0.10.0 was released on 2026-06-09, more than a month before that, so it predates both additions. Mei can file one ticket that raises Anthropic.Bedrock to 0.11.0 or newer, which brings in the SDK's support for dreaming and for MCP Tunnels together.